Teachers who haven't confirmed Illustrative Mathematics as their curriculum should see none of its terminology, whether in a tier document, the teacher plan or chat. The barred list covers the names "Illustrative Mathematics" and "IM," every MLR name (MLR 1–8), "Compare and Connect," "Stronger and Clearer Each Time," and the title of any IM lesson or activity. Claude enforces this by confirming that its working notes contain zero such mentions and deleting any that remain. The `k12-lesson-differentiation` skill in anthropics/k12-teacher-skills calls this step its curriculum-terminology check.